**I assumed I'd send my Anthropic API key as a bearer token when creating an external key on Claude Platform on AWS, same as always. Is that right?**

That header belongs to `api.anthropic.com`. There, the beta Create External Key call, which registers a KMS key as a CMEK config for your organization, carries `Authorization: Bearer $ANTHROPIC_API_KEY`. On Claude Platform on AWS you authenticate with AWS Signature Version 4 (SigV4) instead, which signs the request with your AWS credentials. In curl, two options do the signing:

```bash
--aws-sigv4 "aws:amz:$AWS_REGION:aws-external-anthropic" \
--user "$AWS_ACCESS_KEY_ID:$AWS_SECRET_ACCESS_KEY"
```

The first names the region and service, and the second supplies the access key ID and secret access key. Anthropic's example request also sends `x-amz-security-token: $AWS_SESSION_TOKEN` and `anthropic-workspace-id: $ANTHROPIC_AWS_WORKSPACE_ID`, and it goes to `https://aws-external-anthropic.$AWS_REGION.api.aws/v1/organizations/external_keys`.